An operator who sees a connector request end in a redirect or a 421 might start by suspecting the proxy of the Claude Enterprise MCP tunnel. The status comes from the MCP server, though, since the proxy returns responses exactly as the server produced them. Correct the server's configuration or the URL of the connector instead. In the proxy's log, this case shows up as a `request completed` line carrying status 421 or one of the redirect statuses 301, 302, 307, and 308.